The `grant_types` field in client metadata is where a Model Context Protocol (MCP) client advertises refresh token support. Under SEP-2207, created on 2026-02-04, a client SHOULD include `refresh_token` in `grant_types` if it intends to use refresh tokens and is capable of storing them securely. Listing the value indicates support but does not guarantee that the Authorization Server will issue a refresh token. SEP-2207 is a Final record of the accepted design, and the current MCP specification remains authoritative.